**`serverCommand` in `deniedMcpServers` blocks one command only**

In Claude Code, a `serverCommand` entry placed in the `deniedMcpServers` denylist blocks just the exact command it lists. The same MCP server still loads if it's started with a different command. To limit which servers can run, use `allowedMcpServers` instead: list each permitted local server by command and each permitted remote server by URL, then restrict the allowlist to managed settings.

```json
{
  "allowedMcpServers": [
    { "serverCommand": ["npx", "-y", "@modelcontextprotocol/server-filesystem", "."] },
    { "serverUrl": "https://mcp.example.com/*" }
  ],
  "allowManagedMcpServersOnly": true
}
```